My home-directory CLAUDE.md already describes my company. The employment-legal setup interview will just pull from that, right?

It won't. The cold-start-interview skill of the employment-legal plugin in anthropics/claude-for-legal tells Claude to build a fresh professional profile from two inputs only: the answers you type and the documents you explicitly upload. Claude is instructed not to read `~/CLAUDE.md`, your personal Claude history, other conversations, personal notes or any ambient context to fill in practice details. When something relevant, such as your company name, is already visible in the current conversation, Claude is to raise it as a question first: "I think you mentioned X earlier — should I use that?" Nothing personal enters the practice configuration unless you type it or approve it.